**Is there a plugin that gives Claude Code proper Java support, like understanding my code and helping refactor it?**

Yes, the jdtls-lsp plugin does this. It provides the Java language server Eclipse JDT.LS for Claude Code, which supplies code intelligence and refactoring. The plugin sits in the `plugins` folder of Anthropic's claude-plugins-official repository on GitHub, the folder that holds internal plugins developed and maintained by Anthropic. The repository's README tells users to make sure they trust a plugin before installing, updating or using it, because Anthropic does not control what software plugins include and cannot verify that they will work as intended or won't change.